For one kind of request from a `limited` cloud sandbox in Claude Managed Agents (beta), the ownership check looks at a token in place of an API key. When another organization owns that token, the response is 403, even for an organization you trust, under a rollout staged from December 14, 2026. The request is one that triggers a Claude Code routine, and the token is the routine's own.